Richpanel presents its product as "a new way to run support." By the company's account on its Claude marketplace listing, that means a team of AI agents together with the helpdesk they work in, which takes the place of a legacy ticketing system with AI bolted on. Richpanel also describes itself as one of the fastest-growing choices for AI customer support.